**Incomplete `input` at the end of a stream helper's message**

The presence of a `tool_use` block in a stream helper's final message doesn't prove that its arguments are whole. In the Claude Python and TypeScript SDKs, that last block can hold partial `input`, and on the stream itself the block of a mismatched strict tool call can be left open. Both can occur when a model later than Claude 5.5 stops with `schema_enforcement_failed`, so read the stop reason before running a tool.